Developers who want help from Claude with programming work, without leaving the command line, have a terminal-based option from Anthropic. That tool is Claude Code. It puts Claude directly in the terminal and acts there as an agentic coding assistant, one that works as an AI agent on coding jobs. When someone asks which Anthropic application brings Claude to the command line for software development, Claude Code is the answer.